**Q: I started `claude self-hosted-runner` on a new box, but it never shows up in our environment. Where do I begin?**

Check two things. First, confirm that the host can reach `api.anthropic.com` over HTTPS. Second, confirm that the environment secret the runner uses is current.

The runner's own output tells you whether authentication is the problem: on an auth failure it logs a `[runner:fatal]` line that includes the rejection reason, so search for that tag. This applies to Claude Code self-hosted environments, which run cloud sessions on runners (processes you deploy inside your own network) and are in public beta on Team and Enterprise plans.